Luis builds a logistics assistant where the tracking specialist handles most messages and often passes work to the rescheduling specialist. He has a few old tests and does not want them thrown away.

The Baseline step of Anthropic's single-agent-loop-kit hands eval building off to this command:

```
/claude-api build-eval
```

Claude tells it what already exists, so that it adapts and extends instead of starting again. The requested set covers each subagent roughly in proportion to its traffic, so tracking would get the largest share. It has a task for each chain of subagents that the kit's inventory lists (`chains_with`) and that the coupling map shows in production, since shared context matters most there. It also includes multi-turn tasks if the product is conversational, which Luis's assistant is.